**Could someone show me a curl command to delete a Claude API user profile? I have an API key and the profile's ID, I just don't know how to put them together.**

Put the profile's `uprof_...` ID in `USER_PROFILE_ID` and your key in `ANTHROPIC_API_KEY`, then run:

```bash
curl https://api.anthropic.com/v1/user_profiles/$USER_PROFILE_ID \
    -X DELETE \
    -H 'anthropic-version: 2026-10-21' \
    -H "Authorization: Bearer $ANTHROPIC_API_KEY"
```

The `-X DELETE` flag sets the HTTP method, the ID sits at the end of the URL path, and the key is passed as a bearer token in the `Authorization` header. Make sure your application has stopped sending that profile's ID before you run the command.